`~/.claude/plugins/config/claude-for-legal/ip-legal/` is the directory where the ip-legal plugin from Anthropic's claude-for-legal repository keeps matter data. The practice profile sits there as `CLAUDE.md`, and each matter has a folder at `matters/<slug>/`, named by the matter's slug. In that folder, `matter.md` records client, counterparty, matter type, key facts and overrides. `history.md` is a dated log of events, decisions, drafts and reviews, `notes.md` holds free-form working notes, and an optional `outputs/` subfolder holds skill outputs for the matter.